# Design note: whether to list our connector in the Claude Connectors Directory

**Context.** Our team has built a connector for Claude that includes an MCP App. We need to decide whether to submit it to the Connectors Directory, Anthropic's catalog of connectors, or to share its URL only.

**Option A: stay unlisted.** Listing is optional. Directory connectors and custom connectors, which users add themselves, run on the same technology. Anyone who has our URL can add the connector as a custom connector, and that remains possible if we list later.

**Option B: list it.** A listing lets other people discover the connector and attaches a review label. The label is a checkmark if Anthropic has verified the connector, or **Community** if Anthropic has screened it without an in-depth review.

**What listing leaves alone.** The tools our connector exposes are the same under either option.

**What the label touches.** A label reflects the level of review received and shapes how the connector is displayed and discovered in the directory. It also affects some of what a connector can do in Claude. One example is whether an MCP App's embedded websites and entry points are available, which is relevant to us because we ship an MCP App.

**Decision.** We will list, because we want people outside our current users to find the connector. The path begins with the connector pre-submission checklist, followed by submission. Anthropic then scans the server automatically for policy compliance and by default approves it as a Community connector. Publishing it after approval is our task.